**Where the waiting happens in an async tool exchange**

During a 4-minute test run, the application simply holds back its answer to Claude's `wait` call. In this Claude API example, two requests come before that pause. One carries the user's task and yields a call to the custom tool `run_tests`. The next immediately returns `status: "running"`, after which Claude notes that the tests are underway and calls `wait`. A third request follows once the tests end, carrying the `wait` result together with a second `run_tests` result that holds the outcome. This sequence is how async tools work with the wait tool.